**Adapting a token endpoint that normally returns refresh tokens**

An OAuth server that hands out refresh tokens by habit needs a different response for Claude Managed Agents. With workload authorization grants (beta JWTs that identify an agent and its organization), leave the refresh token out, since Anthropic obtains each replacement access token by signing a fresh grant. What Anthropic does need in order to renew ahead of expiry is the lifetime of the token you issued. Supply it in every successful response through the `expires_in` field, for example `"expires_in": 300`.